Payment options, card BIN details and subscription status each have their own tool for Claude users with a connected Paytm merchant account: `fetch_payment_options`, `fetch_card_bin_details` and `fetch_subscription_status`. The three sit alongside a larger set of tools that cover orders, payment links, refunds and settlements. All of them are offered by Paytm Payment Gateway, a listing on the Claude marketplace.